The founder of a three-person booking startup, Leila keeps a spreadsheet of forty possible projects with gut-feel scores beside them. She can staff only one large effort this quarter and doesn't trust her own rankings.

The `/big-bets` command in Claude Code is built for that choice. It finds and ranks large jobs, such as a new feature or a cost fix, that could make or save the most money. She enters it at the Claude Code prompt or in a new cloud session:

```text
/big-bets
```

Claude researches her repository or idea in a cloud session, drawing on sources such as code, issues, git history, and the web. Leila then sees an estimate of each job's worth and chooses which jobs Claude works on.

The command is in public beta on some plans, requires access to auto mode, and is unavailable in organizations with the HIPAA configuration.